Two near-identical config files, one per record format, were the first draft from a developer at a ski resort's lift-pass system, who assumed that the formats for hashing Anthropic access records had little in common. They overlap almost entirely. In the Access Transparency transparency log (beta) on Claude Platform, a leaf version is a fixed set of event fields that get hashed, each either required or optional. Versions `0x01` and `0x02` require the same 11 fields, so one Python list serves both:

```python
REQUIRED = [
    "id", "type", "created_at", "accessed_at", "organization_id",
    "organization_uuid", "workspace_id", "accessor_department",
    "reason_code", "actor", "resource_details",
]
OPTIONAL = {0x01: [], 0x02: ["user_profile_id"]}
```

The sole difference is on the last line. Version `0x01` defines no optional field. Version `0x02` defines one, `user_profile_id`, the ID of the user profile that the accessed or preserved data was created under.